A validation error on a large screenshot can surprise a developer who is used to the Claude API scaling big images down. Automatic resizing has an exception: images over the model's limits are refused when they are screenshots or zoom images sent back as a `tool_result`. The exception covers two toolsets, computer use and browser use, where an oversized image ends in rejection instead of a resize.